# Two clocks for MCP tool calls: Claude Code and the Claude app

A slow MCP tool can be cut off before it finishes, and the rule that cuts it off depends on where Claude is running. Claude Code measures silence, while the Claude app measures total duration.

## Claude Code measures silence

Claude Code starts a timer when Claude calls a tool. The limit on that timer is called the idle timeout, and by default it is five minutes for a server reached at a URL over HTTP and 30 minutes for a local server over stdio. If the tool produces neither a result nor a progress update before the limit, Claude Code ends the call and Claude receives an error message.

A progress update, formally a progress notification, is a short message saying how far along the tool is. Every one that arrives sets the timer back to zero. A tool that installs software on 12 tablets over 12 minutes can therefore finish over HTTP, as long as it reports after each one-minute installation.

## The Claude app measures duration

On the web and desktop, the Claude app allows a call to a remote MCP server four minutes from start to finish. Since the cap applies to the whole call, progress updates aren't enough to keep the same 12-minute job running there. The job has to be divided into several shorter tool calls, each of which returns before four minutes are up, tells Claude what remains, and skips what earlier calls completed.

| | Claude Code | Claude app (web and desktop, remote server) |
|---|---|---|
| What is limited | Time between updates | Total time of a call |
| Limit | Five or 30 minutes by default | Four minutes |
| Remedy | Send progress updates | Split the work |